**The same error code from three buttons**

Support tickets for a smart-home company's admin panel keep quoting `workflow_run_open`. It appears after different clicks, and the developer wants a map of when to expect it.

Claude Managed Agents (beta) returns 400 with `error.details.error_code: "workflow_run_open"` to protect open workflow runs, the background executions of programs that an agent writes to run many agents.

- **Updating the session's `agent`:** refused while any run is open, even a paused one.
- **Archiving a run's thread:** refused while that run is open, running or idle, unless the server has already archived the thread. The panel can drop this button, because the server archives a run's threads itself.
- **Archiving or deleting the session:** might return 400, possibly with this code, whatever the session's status. It might also succeed, so the panel handles both outcomes.